**Code review: a cleanup script for dreams**

The script under review uses the Python SDK to clean up dreams in Claude Managed Agents. Dreams (research preview on the Claude API) are asynchronous jobs that turn a memory store and past sessions into a new memory store. A later step, planned by the author, deletes old input stores.

```python
for d in client.beta.dreams.list(limit=20):
    client.beta.dreams.archive(d.id)
```

**Comment 1: the loop ignores status.** `list` returns the workspace's non-archived dreams, newest first, and those can include unfinished jobs. Archiving a `pending` or `running` dream returns 400, and such a dream has to be canceled first. Filter for terminal states:

```python
for d in client.beta.dreams.list(limit=20):
    if d.status in ("completed", "failed", "canceled"):
        client.beta.dreams.archive(d.id)
```

The call sets `archived_at` without altering `status`, and repeating it on an archived dream is an idempotent no-op. The `limit` of 20 matches the default. It can go up to 100, and the `page` cursor handles pagination.

**Comment 2: archiving is permanent.** No unarchive operation exists. An archived dream drops out of default list responses, though it can still be read by ID, and it shows up in lists when `include_archived` is `true`.

**Comment 3: output stores stay behind.** Archiving a dream leaves its output memory store alone. Removing those stores takes separate Memory Stores API calls.

**Comment 4: the planned store deletion has no safety net.** The author assumed that a 400 would also protect stores in use. That guard covers only archiving the dream. Deleting or archiving an input store while its dream is `pending` or `running` makes the dream fail with `input_memory_store_unavailable`, and deleting an input session causes `input_session_unavailable`. The script should skip the inputs of unfinished dreams.